Restricting what Claude Code's Bash commands can reach at the operating system level requires turning on sandboxing. A permission prompt alone leaves an approved Bash command free to write anywhere the user account can. With sandboxing, commands are isolated in two respects, the filesystem and the network. The feature is called the sandboxed Bash tool, and `/sandbox` is the command that configures it.